**Q: I already ran `ant apply .` in `webhook-demo/` for another provider in claude-quickstarts. I believe I can skip it for Daytona. Correct?**

Correct. The five webhook-started providers in anthropics/claude-quickstarts share that one directory, so the setup is run once whichever of them you deploy, Daytona included.

For anyone who has not done it yet, the command runs from `managed-agents/self-hosted-sandboxes/webhook-demo/`:

```sh
ant apply .
```

It reads the demo agent from `agents/webhook-demo.md` and the self-hosted environment from `environments/webhook-demo.yaml`, and shows the plan. Once you approve, it creates both and records their IDs in `claude-lock.json`.